**Quieting the Claude Code interface**

If the spinner, shimmer and flash animations in Claude Code are distracting, `prefersReducedMotion` cuts them down or switches them off. The grayed-out suggestions in the input box are hidden through `promptSuggestionEnabled`. For an `@` file picker that leaves out gitignored files, the key is `respectGitignore`. When a `!` shell command should run without Claude replying afterward, set `respondToBashCommands`. These keys are accepted in `~/.claude/settings.json`, `.claude/settings.json`, `.claude/settings.local.json` and managed settings.